**Q: I assumed the Guidepoint plugin would just hand Claude paraphrased summaries of expert interviews, with no way to check where a claim came from. Is that how it works?**

That isn't how Guidepoint's listing in the Claude marketplace describes it. According to the listing, Claude pulls verbatim excerpts, meaning the expert's exact words, from 100,000+ compliance-reviewed expert interview transcripts. Every source transcript is linked inline, so an excerpt comes with a link to the transcript it was taken from. Guidepoint presents that inline linking as the way to get "verifiable, trusted data": a reader can follow the link and check the excerpt against the original interview.